Two needs come up when an MCP client drives Claude Managed Agents: getting a result from a session's event stream in one call, and restricting what someone with a bearer token can reach. An agent allowlist handles the restriction. The event stream is collapsed into one request and one response by a tool named `wait_for_idle`. Both are part of Managed Agents: MCP Server (TypeScript), a quickstart in Anthropic's claude-quickstarts repository.